**Correcting a tag doesn't rewrite last week's cost**

A member notices that a Claude Code session carried the wrong cost code all week and changes it. The week's usage stays under the original value. Moving the session out of a project, or into one, likewise leaves earlier usage where it was, although some older usage is an exception after a move. This is how past usage behaves in Usage and Cost Analytics API reports with chat and session tags, a beta for eligible Claude Enterprise organizations.